The card-declines triage reference in anthropics/oncall-kit, a fictional example, has five parts: Symptoms, First checks (in order), Correlation table, Known causes and Escalation. The table's header row reads:

```
| If you see | And | It usually means | Then |
```

Every row ends with a note giving how many times the pattern was seen and which incident IDs support it, for instance *(seen 2×: INC-325, 342)*. Known causes does not list the causes itself. It points to the `#card-declines` tag in `lessons.md`.